**Q: Since the block is called `slack_parent_channel`, I assumed the ID field inside it also has "parent" in its name. Is that how `anthropic_beta_claude_tag_slack_workspace` does it?**

No, the field is named `slack_channel_id`, the same name used under `slack_channel`. In the Anthropic Terraform provider's `anthropic_beta_claude_tag_slack_workspace` data source, `sources` names the settings level each setting's value comes from, and `slack_parent_channel` is one of those levels. Under both `sources.model` and `sources.reply_mode`, it holds one read-only String:

```
sources.model.slack_parent_channel.slack_channel_id
sources.reply_mode.slack_parent_channel.slack_channel_id
```

In this position the value is the parent channel's identifier, and it starts with `slch_`. The enclosing member, not the field name, tells you that the ID refers to the parent channel.